Deciding whether an agent can search or fetch the web is best done at the tool level in Claude Managed Agents. The advice is to list `web_fetch` and `web_search` by name in the `configs` of `agent_toolset_20260401`, begin with both off, and enable each as needed. Leaving the matter to the environment works poorly: unless its `networking` value is `limited`, that setting does not restrict the two web tools, and a bare toolset entry has them enabled.